Single-candidate mode in the canva-creator skill, from Anthropic's small-business plugin, means generating 1 Canva design per calendar row instead of the default 3; the owner selects it by saying "single candidate". The skill tells Claude to recommend this mode upfront if the projected total exceeds 30 designs, because large campaigns run out of headroom fast. Before Stage 1 starts, the owner can set 1, 2 or 3 candidates per row, and the chosen value is then locked for the entire session.